**"I invited her yesterday, but she never got an email"**

A paralegal named Sunita invited a colleague to her firm's Claude organization from the account selector. A day later, the colleague's inbox is still empty, and Sunita wonders whether she mistyped the address.

A likely cause is the new member approval setting, which decides what happens to member-to-member invites (invites sent by regular members) on Claude Team and Enterprise plans. It has two options:

- **Approve one-by-one**, the default: the invite request goes to an admin for review, and the invite is sent to the teammate only after an admin approves it.
- **Approve automatically**: the invite is sent right away, and the invitee can join immediately.

If the firm kept the default, Sunita's request is waiting for an admin, and she should ask one to review it. An organization that wants no such wait uses "Approve automatically."